# Runbook: warming a shared prompt before opening to traffic

**Purpose.** On the Claude Messages API, the first request that uses a long system prompt misses the prompt cache. Pre-warming loads the system prompt or tool definitions into the cache before any user sends a real request. For latency-sensitive applications, this can shrink the cache-miss penalty on the first interaction and lower time-to-first-token (TTFT).

**Steps**

1. Identify the last block that the warm-up and the real requests have in common. It is typically the system prompt or the tool definitions.
2. Put an explicit `cache_control` breakpoint on that block. Leave the placeholder user message unmarked, since an entry keyed to the placeholder is one the follow-up request will not hit.
3. Do not rely on automatic caching (a top-level `cache_control` field). It marks the last block, and in a warm-up request the last block is the placeholder.
4. Copy the thinking configuration and `output_config.effort` from production. Both are rendered into the prompt, so a mismatch can write an entry that real traffic never uses.
5. Set `max_tokens: 0` and send the request.

**Expected result.** The API reads the prompt into the model, writes the cache at each breakpoint, and returns at once without generating anything. The response carries an empty `content` array, `stop_reason: "max_tokens"` and a fully populated `usage` block.

**If the request is rejected.** A `max_tokens: 0` request returns `invalid_request_error` when it sets `stream: true`, extended thinking (`thinking.type: "enabled"`), structured outputs (`output_config.format`), or a `tool_choice` of `{"type": "tool", ...}` or `{"type": "any"}`.